`iss`, `sub` and `aud` are the key claims on an access token that Okta issues to a service app through `client_credentials` for Claude API Workload Identity Federation:

- `iss` holds the issuer URL of the authorization server.
- `sub` holds the Client ID of the service app.
- `aud` must equal `https://api.anthropic.com`.

The audience configured on the Okta custom authorization server supplies `aud`, and Anthropic validates the claim against that fixed URL.